Raw media capture in the Zoom Video SDK for Windows delivers video as YUV420 frames and audio as PCM, according to the Zoom plugin's video-sdk/windows skill. Media can also travel in the other direction: an application can inject custom video frames or custom audio into a session, acting as a virtual camera or virtual microphone, by using the external source pattern. The skill's capture examples are `examples/raw-video-capture.md` and `examples/raw-audio-capture.md`, and its injection examples are `examples/send-raw-video.md` and `examples/send-raw-audio.md`.